The "Currently" line on a Claude Tag channel's page reports when a channel rule, which matches Slack channels by name pattern, sets that channel's environment. It appears beneath **Environment**, under **Sessions** on the page's **Advanced** tab, and gives the environment's name followed by the rule's pattern. The line can mislead in two cases. A Slack Connect channel, or a channel where Claude runs with channel-only access, may show the rule there although its sessions do not use the rule's environment.